**Our build agents run a pretty old curl. Will the usual `--fail-with-body` commands for the Claude Desktop configuration Admin API work there?**

Only on curl 7.76 or later, which is the version `--fail-with-body` requires. On an older curl, swap in `--fail`. The trade-off is that `--fail` discards the error message, so you lose text such as the field and rule that a `400` response names. Here is the read command adapted for an older curl:

```bash
curl -sS --fail https://api.anthropic.com/v1/organizations/desktop_config \
  -H "x-api-key: $ANTHROPIC_ADMIN_KEY" \
  -H "anthropic-version: 2023-06-01" \
  -o desktop-config.json.tmp \
  && mv desktop-config.json.tmp desktop-config.json
```

With either flag, the command takes the Admin API key from the `ANTHROPIC_ADMIN_KEY` environment variable, so set that variable on the agent first.